To keep plans short, the author of a video-subtitle timing agent intends to tell the stronger model its token allowance in the prompt and then set a limit as a backstop, assuming that the limit merely chops off whatever runs over.

The cap does more than chop. In the Claude API advisor tool (`advisor_20260301`, beta), an executor model consults an advisor model mid-generation. When you set `max_tokens` on the tool definition in a Messages API request, the server also passes the advisor its remaining-token budget, and the advisor shapes its response to fit.

```python
tools = [{"type": "advisor_20260301", "name": "advisor",
          "model": "claude-opus-5-6", "max_tokens": 2048}]
```

With this Python definition, the budget covers thinking plus text for each call. Truncation remains possible: on Anthropic's hard reasoning benchmark it was near zero at 2048 and around 10 percent at 1024. A truncated result carries `stop_reason: "max_tokens"`.